A ski resort's C# service asks Claude to write the morning slope report. It catches `AnthropicException`, yet it still crashes on days when the mountain's uplink is slow, and the crash log names `TaskCanceledException`.

In the Claude C# SDK, `AnthropicException` in `Anthropic.Exceptions` is the widest SDK class, but two failures arrive as .NET's own types and slip past it. When the SDK stops waiting (a client timeout), the exception is `TaskCanceledException` from `System.Threading.Tasks`. When a connection drops partway through a stream, it is `IOException` from `System.IO`. Each needs its own `catch` block:

```csharp
try { await WriteSlopeReport(); } // the app's method that calls Claude
catch (Anthropic.Exceptions.AnthropicException) { /* API, stream-event or pre-response connection error */ }
catch (System.Threading.Tasks.TaskCanceledException) { /* client timeout */ }
catch (System.IO.IOException) { /* connection dropped mid-stream */ }
```